Tomás, a contractor new to a client's monorepo, has to replace an error type that the API, web and shared packages all depend on. Before asking Claude Code for any edits, he usually types a checklist of steps into a scratch note and pastes it into the chat, hoping the order holds.

Plan mode in Claude Code does this job. For a change that crosses packages, he should plan first in plan mode and let editing come afterward. Claude writes the plan to a file, so the steps exist outside the conversation. That matters in long cross-package sessions, which compact their context as they go: Claude Code re-injects the plan file after each compaction. Tomás can describe the new error type and all affected packages, have Claude produce the plan, and then start the edits.